Earlier in a conversation, a startup founder named her company in passing. When she starts setting up the employment-legal plugin from anthropics/claude-for-legal, she expects the name to be filled in already and wants to know why she is being asked about it.

The plugin's `cold-start-interview` skill tells Claude to build a fresh professional profile from only two inputs: the user's typed answers and the documents the user explicitly uploads. Claude is told not to read personal Claude history, other conversations, `~/CLAUDE.md`, personal notes or ambient context to fill in practice details. When something relevant, such as a company name, is already visible in the conversation, Claude is to raise it as a question first: "I think you mentioned X earlier — should I use that?" Nothing personal enters her practice configuration unless she types it or approves it.